**The Reveal toggle and Export on the MCP Inspector's Network tab**

**Reveal** uncovers credential values that the MCP Inspector web client's Network tab (its HTTP view) shows as `••••••••`. The toggle works per body and per headers table, and the log itself keeps those values as sent. **Export** writes redacted copies. Three things cannot be revealed, because they are removed when the entry is captured: a URL's credential query parameters, webhook signing secrets, and truncated JSON bodies. The Protocol and Console tabs otherwise show traffic as sent.